**`Not logged in` and a sign-in from another window**

An interactive Claude Code session showing `Not logged in · Please run /login` can recover without a restart. If you sign in with your claude.ai account in another Claude Code window that uses the same configuration directory, the session starts using that login on its own. Before v2.1.286 on macOS, the session could keep showing the message after such a sign-in, so on those versions you restart the session that shows it.